**Choosing names for `SELF_HOSTED_AGENT_PROXY_STRIP_HEADERS`**

`SELF_HOSTED_AGENT_PROXY_STRIP_HEADERS` removes the session's listed headers from every request that Claude Code's self-hosted Agent Proxy decrypts. Because the destination host then doesn't receive them from the session, list only headers that no tool in your sessions needs. Stripping also applies to calls to the Anthropic API, so if you put `Authorization` in the list, you must register runners directly.